**Will moving from `ant` flags to env vars stop the token rejections?**

*My GitHub Actions job passes `--federation-rule`, `--organization-id`, `--service-account-id` and `--identity-token-file` to five `ant` commands. Only the first succeeds.*

It won't help. The `ant` CLI accepts both those flags and the federation environment variables, but either way each command starts its own exchange of the identity token.

GitHub Actions tokens include a `jti` claim, and by default Anthropic accepts an identity token with that claim a single time. Your second command presents an already used token and is rejected.

Switch to a federation profile. A profile caches the access token between commands, which avoids a new exchange for each one. Use it for any Claude Workload Identity Federation workload that runs `ant` more than once.